An IT integration engineer has been asked to let an AI assistant read from business software, machine readings and a pile of procedure documents, all kept in separate places. She looks for a manufacturer that has done it and for the methods it used.

TAMKO Building Products connected Claude to four kinds of source, according to CEO David Humphreys: SAP, Salesforce, the systems that record sensor data from its plants (its plant historians), and the SharePoint libraries that hold its manuals and procedures. The roofing company made these connections using two techniques, the Model Context Protocol (MCP) and Retrieval Augmented Generation (RAG). Humphreys described this work to Anthropic while explaining why he recommends data as the first step, saying that AI is only as useful as what it can see.